**When Claude runs an NRQL query or builds a report against New Relic, what are the underlying tools called?**

In the New Relic connector for Claude, the tool that runs NRQL, the query language used with New Relic, is `execute_nrql_query`. Reports come from two tools: `generate_alert_insights_report` produces the alert insight report, and `generate_user_impact_report` produces the user impact report. The connector also includes a utility tool named `convert_time_period_to_epoch_ms`, which, as its name indicates, converts a time period to epoch milliseconds. These four sit alongside the connector's analysis, retrieval and listing tools.